# Design note: recording spend for every outcome of a Claude Agent SDK call

**Goal.** Our job runner calls `query()` from the Claude Agent SDK and stores an approximate cost per job. Accurate tracking has to allow for the placeholder output count on assistant messages, the tokens spent by failed conversations, and the separate pricing of cache tokens. This note settles how we handle failures.

**Rule 1: record every result message.** `usage` and `total_cost_usd` appear on error results as well as on `success` results. A run that stops midway has still consumed tokens, so an error `subtype` is no reason to skip the result. Python workers test both fields for `None` first, because the Python SDK declares them optional.

**Rule 2: prefer cumulative fields on a budget stop.** A result with subtype `error_max_budget_usd` has a `usage` object that excludes the response that went over the budget. We read `total_cost_usd` or `modelUsage` in that case, since both count that response.

**Rule 3: distrust zeros after a crash.** If the Claude Code process dies, the call may end with no final result. It may instead end with `error_during_execution` and zeroed `usage`, `total_cost_usd` and `modelUsage`. A zeroed result must never overwrite a stored value.

**Rule 4: retain the most recent good result.** The first recovery source after a crash is the previous turn's result, which carries the running total in streaming input mode (one call, many user turns). The runner treats it as unusable when no result preceded the crash, or when that turn was the `/clear` itself and so covers only the reset.

**Limit.** `total_cost_usd` is a client-side estimate. We use it for approximate budgeting and never to trigger financial decisions.